**Decision guide: is the enterprise plugin pattern the right fit?**

The plugin-structure skill, found in the plugin-dev plugin of Anthropic's claude-plugins-official repository, offers `enterprise-devops` as its advanced example. This made-up Claude Code plugin is described as complex and enterprise-grade, and the example states when its pattern applies.

**Step 1: Check your situation.** The example recommends the pattern in six cases:

- You run large-scale enterprise deployments.
- You manage multiple environments.
- Your CI/CD workflows are complex.
- You have integrated monitoring requirements.
- Your infrastructure is security-critical.
- Your team has collaboration needs.

**Step 2: Look at what the pattern includes.** Among its components are three custom MCP servers, each giving the plugin a connection to one kind of system. The Kubernetes server handles cluster operations, the Terraform server handles infrastructure provisioning, and the GitHub Actions server handles CI/CD automation.

**Step 3: Match each growth concern to a structural choice.** The example lists five scaling considerations:

| Concern | What the example does |
|---|---|
| Performance | Separate MCP servers for parallel operations |
| Organization | Multi-level directories for scalability |
| Maintainability | Shared libraries that reduce duplication |
| Flexibility | Environment configs that enable customization |
| Security | Layered security hooks and validation |

Suppose a platform team deploys to development, staging and production, provisions infrastructure with Terraform and builds with GitHub Actions. Multiple environments put it on the list in step 1. The performance row corresponds to the example's three distinct servers, and the flexibility row points toward per-environment configs.